**The plugin endpoints are filed under beta, so I figured every call has to carry a beta header. Will Get Plugin Version fail without one?**

The beta header is optional. The Get Plugin Version endpoint of the Claude Plugins API (for Claude Enterprise organizations) accepts `anthropic-beta: ce-plugins-2026-09-01` but does not require it. The rule to remember concerns the other header: a request that omits the beta header must send `anthropic-version`.

This call leaves out the beta header and supplies the version header:

```bash
curl https://api.anthropic.com/v1/organizations/plugins/$PLUGIN_ID/versions/$VERSION \
    -H 'anthropic-version: 2026-10-21' \
    -H "Authorization: Bearer $ANTHROPIC_API_KEY"
```

Existing code that already sends `anthropic-beta: ce-plugins-2026-09-01` can keep doing so.